# Design note: placing three automations for a repository team

**Context.** A team with a github.com repository wants three things from Claude, and nobody on the team runs Claude Code locally.

1. Developers should be able to ask for a fix from a discussion thread.
2. A fixed task should run by itself when a certain GitHub event occurs.
3. An internal job that does not run in GitHub Actions should also use Claude.

**Items 1 and 2: the Claude Code GitHub Action.** This action (`claude-code-action`) runs Claude Code inside repository workflows, and its two triggers match these needs. When a developer mentions `@claude` in a pull request or issue comment, Claude analyzes code, implements changes, and pushes commits. For the unattended task, the team gives the action a prompt, which can run automatically on any GitHub event.

**Item 3: the Claude Agent SDK.** Custom automation outside GitHub Actions belongs to the Claude Agent SDK. The action is built on that SDK, so all three items rest on the same foundation.

**Setup path.** Quick setup runs `/install-github-app` from Claude Code and prepares the authentication secret and workflow files. The team chooses manual setup instead, for two reasons that manual setup is meant for: Claude Code isn't run locally, and the team wants full control of its workflow files. A failure of `/install-github-app` is the third case that calls for the manual path.

**Work to assign.** One person installs the Claude GitHub App, adds the secret, and copies the workflow file into the repository. That person must have admin access to the repository, as quick setup would also have required.